# Support exchange: "Can we empty the Bundle's plugins and rebuild from our file?"

**Request from a Go developer:** Our Claude Tag Bundle's plugin list is cluttered. We want to wipe it through the Claude Tag API (beta, Claude Enterprise only) and reload the IDs from a file we saved last quarter.

**Reply:** Wiping is simple. In Go, send `PluginIDs` as `[]string{}` to Update Bundle Plugins. The equivalents are `List.of()` in Java, `--plugin-id '[]'` in the CLI, and `[]` elsewhere. The rebuild carries three risks.

First, your file may be incomplete. People can edit the list in claude.ai, and read-only mode doesn't stop them. For some services, claude.ai adds Anthropic's plugin when someone connects a credential. A saved copy has to be merged with a fresh read, or those additions disappear.

Second, the clutter is allowed to stay. The unpaginated Get Bundle Plugins response can contain plugins hidden from members after they were added, plugins that stopped loading (deleted, withheld by content scanning, or hidden with their marketplace), and claude.ai entries that aren't plugin IDs. The response doesn't mark which plugins load, and an update accepts all of these entries unchanged.

Third, every plugin becomes an addition after a wipe. The API restores a removed plugin only if your organization has no restriction on changes and the plugin still meets each condition for adding plugins. Meeting them can require clearing `not_available` settings or group settings, which can make the plugin available to more members. Should it come to that, write the settings down first, and reinstate them after the plugin is back in every Bundle.

**Recommendation:** Read the list, drop only the IDs that you're sure about, and send the rest in one update.